An expense app pulls merchant names and totals from receipts by making the model call one extraction tool every time. On Claude Sonnet 5.5 that trick fails with a 400 from the Claude API: `tool_choice: type "tool" and "any" are not supported for this model.`

Forcing a tool call with `tool_choice: {type: "any"}` or `{type: "tool", name: ...}` is rejected on Claude Fable 5.2 and 5.1, Claude Mythos 5.2 and 5.1, Claude Opus 5.6 and 5.5, and Claude Sonnet 5.6 and 5.5. The same 400 appears on `count_tokens` and in Batches.

The developer has two replacements. She can send `tool_choice: {type: "auto"}` with a prompt instruction telling the model to use the tool, adding `strict: true` for schema-valid arguments. She can also use structured outputs, which constrain the output to a schema.